IDs saved in client code from the hosted Claude Managed Agents service have to be updated when the application moves to a self-hosted server. Memory stores, vault credentials, skills, and agents are all created again there, and past sessions can't be brought over. The cause is that a self-hosted Claude Managed Agents server keeps its own database, which starts empty. Look for the recreated resources in the server's console rather than the Claude Console.